**Plugin labels in the Claude Code VS Code extension**

A plugin label is the text that the Claude Code VS Code extension's chat panel attaches to anything a mod draws or rewrites. The panel puts a frame around that content and labels it with the name of the plugin that contains the mod. For a plugin named `token-chart`, the labels read **From the token-chart plugin** or **Edited by the token-chart plugin**. Mod authors who also target the terminal should count this framing among the panel's differences.